**The Photo Restoration plugin in the Claude marketplace is just a single component, right?**

No, its listing shows two items under "What's included." The first is Megascenes Photo Restoration, which connects to megascenes.com. The second is named `photo-restoration`, written in lowercase with a hyphen, and its description says to use it whenever a person asks for a restored photo. The names are close enough to be confused, but they are separate entries. Both belong to the one Photo Restoration plugin, which restores old or damaged photos from a user's MegaScenes library.